For a coding agent on Claude Opus 5.5 at `medium` effort that needs to get cheaper, lower effort is the first comparison to make. Mixing `low` and `medium` without subagents would give roughly what delegation gave at equal cost on Anthropic's internal coding benchmark on Claude Managed Agents. There, delegation with a short prompt saved 32% per attempt and lost about 4 percentage points of pass rate, with a 95% interval of 1.3 to 7.1. The delegated workers were Claude Haiku 5.5 subagents, which proved an alternative to reduced effort and no better.